Waiting a few minutes and signing in as a different admin solve different problems in Anthropic's Verification Portal, so the wording on screen decides which one applies. Both belong to the same situation: a linked cloud account was refreshed, but no Claude Platform organization got linked. The portal reports either “No Claude Platform organization was found for this account” or “The Claude Platform organization on this account is already managed under another Verification Portal profile”. These are the two messages to tell apart after clicking **Refresh**.